On Devin's laptop, his Claude Code plugin runs fine when he loads it from the folder where he writes it, using `--plugin-dir`. Then he installs the same plugin the way his teammates will, and its bundled MCP server fails to start.

The difference is location. Claude Code copies an installed plugin into its cache, so a path that only works from the source directory breaks after install. Devin's server configuration pointed at a script in his working folder.

The fix is to write paths inside the plugin with the `${CLAUDE_PLUGIN_ROOT}` variable, for example:

```text
${CLAUDE_PLUGIN_ROOT}/server.js
```

That covers files within the plugin directory. A path that reaches outside it, such as `../shared-utils`, points at nothing in the cache. Devin would need to move those files inside the plugin or reference them through a symlink inside it.